# Questions and answers before opening the knowledge-wiki notebook

**What is the knowledge-wiki quickstart built on?**
It is a folder, `managed-agents/knowledge-wiki`, in the anthropics/claude-quickstarts repository on GitHub, and all of it runs on the Claude Managed Agents beta. The parts it uses are memory stores, agents, sessions and dynamic workflows.

**Does Managed Agents have to be switched on, or beta headers added by hand?**
According to the folder's setup file, skill.md, the feature is on by default for API organizations, and sending the beta headers is handled by the SDK.

**Which Python does it need?**
Version 3.11 is the minimum.

**Where does the notebook get its credentials?**
None are passed in code. The client is built as `Anthropic()`, so the first match in the standard chain is used. `ANTHROPIC_API_KEY` is tried first and `ANTHROPIC_AUTH_TOKEN` second. After those come the profile named in `ANTHROPIC_PROFILE`, Workload Identity Federation, and finally the active profile from `ant auth login`.

**How is the notebook started?**

```bash
jupyter lab distill_documents_into_knowledge_wiki.ipynb
```

**Is there anything to read before running cells?**
Yes. When Claude guides the setup, skill.md has it recommend the "How it works" part of `README.md` first. The reason given is that the pipeline has a few non-obvious steps:

- the schema seeded into the store
- one message that states the goal and names the agents
- the checks on what ran
- the read-only analyst attach